Dana, an IT technician at a secondary school, is preparing laptops for a programming class that will use Claude Code on Java exercises. The machines already run Java programs, and she asks whether the existing installation is enough for the Java tooling the teacher requested.

That depends on two checks. The jdtls-lsp plugin, which brings the Eclipse JDT.LS Java language server to Claude Code for code intelligence and refactoring, requires Java 17 or later. It also requires a JDK, the Java development kit, and not just a JRE, the Java runtime environment.

A laptop that has only a JRE does not meet the requirement, even if its version is 17 or later. A laptop with a JDK older than 17 falls short as well. Dana needs a JDK at version 17 or later on each machine.